**Q: I take it the S&P Global earnings preview skill pulls eight quarters of segment data so it can compare against the prior year. True? And what if that older quarter is missing?**

True. The `earnings-preview-single` skill in the partner-built S&P Global plugin (Anthropic's `anthropics/financial-services` repository) requests 8 quarters rather than 4 because year-over-year (y/y) comparisons need the year-ago quarter. Its example is Q3 2025: calculating y/y for that period requires Q3 2024, the 5th quarter back. If the prior-year quarter's segment data is not in the API response from `get_segments_from_identifiers`, the skill tells Claude not to estimate or fabricate it. The report states "y/y not available" instead.